A server author finds a gap in an accepted Model Context Protocol (MCP) extension, an optional addition to the protocol, and fears that the fix must wait for the project's top reviewers and the next core release. SEP-2133, the MCP extensions proposal created 2025-01-21 with Final status, removes both waits. Once accepted, an extension may be iterated on with no further review from the Core Maintainers. The maintainers of the extension's repository review and accept changes, and they SHOULD coordinate them through the relevant working groups, so that is where she takes her fix. Because extensions are independent of the core protocol, an update may be deployed at any time. One condition applies: the change MUST account for backwards compatibility in its design. Post-finalization changes to these rules appear in the current specification.